`block.type === "fallback"` is the TypeScript check that narrows an item of `response.content` to a `fallback` block. The Claude API emits these blocks under server-side refusal fallbacks (the beta `fallbacks` parameter) to mark where one model handed off to another. Once narrowed, the block exposes `from.model`, the model that declined, and `to.model`, the model that continued.

```typescript
for (const block of response.content) {
  if (block.type === "fallback") {
    console.log(`${block.from.model} declined; ${block.to.model} continued`);
  }
}
```

On a sticky turn this loop prints nothing, since such turns include no `fallback` block.